The morning after finishing setup of Claude for Government, Nadia signs in and discovers she is now a member of the agency's main organization with the role User. She never added herself, and she worries that she has accidentally demoted her own account.

Nothing was lost. The day before, she created a domain routing rule, which places anyone with a given email domain into a chosen organization. Her own address uses that domain, so the rule applies to her like everyone else. In Claude for Government, a tenant administrator covered by such a rule joins the organization as a User at the following sign-in and retains tenant administration.

An administrator whose address isn't covered by any domain rule isn't placed this way and has to join an organization through a separate procedure.